# Troubleshooting Code Mode in Claude Code: traces and subagents

These entries apply to Code Mode, the experimental Claude Code feature in which Claude writes JavaScript that makes tool calls and the `REPL` tool runs that code.

## I can't find the code's tool calls in my OpenTelemetry traces

Run `claude --version`. On v2.1.333 or later, calls from code are traced beneath the `REPL` call that ran them. Find that `REPL` call, open its `claude_code.tool.execution` span, and look underneath. Don't search for a special span type, because these calls use the same types as calls that Claude makes directly.

## Some spans are missing after code made many calls

Two causes are possible. Claude Code may have exited right away after the calls, or your collector may have fallen behind. Either one can lose spans. Export OpenTelemetry events in addition to traces, and run your audits against the events.

## I want to avoid losing events as well

Look at the collector. It needs to respond quickly, and it needs to accept large requests.

## Claude says the code can't start a subagent

Check `~/.claude/settings.json` for the rule that makes you approve each piece of code before it starts:

```json
{
  "permissions": {
    "ask": ["REPL"]
  }
}
```

When this `ask` rule is present and Claude reports that its code can't start a subagent, remove the rule.